**The `file_id` path parameter**

`file_id` is the only path parameter of the Claude API's Get File Metadata endpoint, `GET /v1/files/{file_id}`. It is a string, and its value is the ID of the File whose metadata is wanted. An ID such as `file_011CNha8iCJcU1wXNR6q4V8w` takes the place of the placeholder in the URL:

```
GET /v1/files/file_011CNha8iCJcU1wXNR6q4V8w
```